Where in the Java builders does the "ask before acting" setting go? A developer on a hotel housekeeping-roster app has searched the session builder and the agent builder for it without luck.

In Claude Managed Agents (beta), that behaviour is the `auto` permission policy, under which a tool call can pause for approval. The Java SDK, from version 2.63.0, models it as `BetaManagedAgentsAutoPolicy`, and it sits two levels inside the agent toolset. The built policy goes into `.permissionPolicy(...)` of a default config, and the default config goes into `.defaultConfig(...)` of the toolset:

```java
BetaManagedAgentsAgentToolset20260401Params.builder()
    .defaultConfig(BetaManagedAgentsAgentToolsetDefaultConfigParams.builder()
        .permissionPolicy(BetaManagedAgentsAutoPolicy.builder().build())
        .build())
    .build()
```

The roster app's event-streaming loop then answers each pause. Unattended runs answer `deny`, and no run should answer `allow` to every paused call.